**ZDR and Claude progress updates: eligible or not, and on which endpoint?**

Eligible. Progress updates, the notes Claude writes between tool calls, qualify for zero data retention (ZDR). The applicable endpoint is `/v1/messages` when it's used with `thinking`, which is where you set `thinking.display` to `"updates"` and send the beta `thinking-display-updates-2026-08-18`.

One condition comes attached: restrictions apply to Covered Models. Check whether the model you plan to call falls under those restrictions before you count on ZDR for it. The feature is in beta on select models, and the setting isn't available with Claude Managed Agents.